# Design note: moving Claude Tag channel settings from Terraform to a custom pipeline

**Context.** A team manages a Slack channel's Claude Tag settings with Anthropic's Terraform provider and now wants its own pipeline to sync them from version control through the Claude Tag API (beta, for Claude Enterprise organizations only). The Terraform configuration has one `anthropic_beta_claude_tag_slack_channel` resource and one `anthropic_beta_claude_tag_bundle_target` resource, which attaches a Claude Tag Bundle.

**Requirement.** The channel must remain in Claude Tag with its Bundle attached.

**Rejected approach: destroy the resources.** Destroying the channel resource removes the channel from Claude Tag irreversibly, along with its settings, sessions and memory. The loss also goes beyond what the configuration files describe: removal deletes configuration that Terraform doesn't show, such as the channel's plugin list, which is why a real removal calls for a look at the channel in claude.ai first. Destroying the Bundle target resource has its own effect, which is to detach the Bundle.

**Chosen approach: `removed` blocks.** Each resource block is replaced by a `removed` block whose `lifecycle` sets `destroy = false`. Terraform then stops managing the channel, and the channel stays in Claude Tag.

```hcl
removed {
  from = anthropic_beta_claude_tag_slack_channel.incidents

  lifecycle {
    destroy = false
  }
}

removed {
  from = anthropic_beta_claude_tag_bundle_target.incidents

  lifecycle {
    destroy = false
  }
}
```

**Rollout.**

1. Replace the channel's resource block with the first `removed` block.
2. Replace the Bundle target with the second. A channel with several Bundle target resources needs one `removed` block for each of them.
3. Run `terraform apply`.